The `enabled` setting of the Claude Tag API (`Enabled` in C# and Go) controls whether Claude is on, and it has a special inheritance path in a Slack Enterprise Grid. One Slack channel can be set up under more than one workspace of its Grid. If neither the channel nor its own workspace sets `enabled`, a `true` stored for that channel under another workspace overrides the organization's Slack defaults. No other setting is inherited across Grid workspaces this way. The API is in beta and limited to Claude Enterprise organizations.